When it is unclear whether a lesson document should be a Claude Doc or printable pages on a Design canvas, the choice falls to Design pages. They are also used for every document when Claude Docs functionality is unavailable. One document is settled in advance: because the teacher writes on the observation template during class, it is made as Design pages. These three rules are given to Claude by `rendering/claude-artifact.md`, part of the `k12-lesson-plan-creation` skill in Anthropic's anthropics/k12-teacher-skills repository.